**Which response fields tell the fallback story?**

*Writing a parser for Claude API responses to requests that use the beta `fallbacks` parameter on `claude-fable-5-2`. What should it read?*

Four places carry the outcome when a declined request may have been re-run on a fallback model:

- `.model` names the model that produced the message.
- `.stop_reason` is `"refusal"` if the whole chain refused.
- Blocks of type `fallback` in `.content` mark the switch points, one per model that ran and declined this turn.
- Entries of type `fallback_message` in `.usage.iterations` are the served-by signal.

The last one also covers sticky turns, which a fallback model serves with no `fallback` block in the content. Read it together with `.stop_reason`, since the fallback model can itself refuse.